**Is it harmless to leave `"running"` in a stored transcript?**

*My agent on `claude-opus-5-6` saves its `messages` when a session ends. Some async tool calls are still marked `status: "running"` in there. Users can reopen sessions days later.*

It can cause trouble on reopen. On the Claude Messages API, a call's state comes from its latest `tool_result` in the conversation. If that result still says `running` when you send the conversation again, Claude might wait for a result that never arrives.

Decide per call when the session ends. If you can still deliver the real outcome later, the call can stay open. Otherwise, end it with a `failed` result before you save, so the reopened conversation shows the call as finished.